`created_at`, `updated_at` and `archived_at` are read-only String attributes of the Anthropic Terraform provider's `anthropic_beta_bedrock_agent` data source, which retrieves a Managed Agents agent on Amazon Bedrock. `created_at` records when version 1 was created and is the same on every version. `updated_at` records when the retrieved version was written. `archived_at` records when the agent was archived and is null if it has not been.

```hcl
data "anthropic_beta_bedrock_agent" "example" {
  agent_id = "<agent ID>"
}

output "created" {
  value = data.anthropic_beta_bedrock_agent.example.created_at
}
```